Two tickets landed on the same developer at an airline crew-rostering vendor. One asks for a Monday summary of last week's Claude Code sessions and commits. The other asks for an on-call page as soon as Claude Code activity spikes. He hopes one polling script can close both.

The tickets need different tools. The Monday summary suits the Claude Code Analytics API, which returns daily aggregated metrics for Claude Code usage on the Claude API. Each `starting_at` value selects a single UTC day, so a week takes seven dates, plus pagination where `has_more` is `true`.

Polling that API faster won't serve the pager. It has no real-time metrics, and its responses include only data older than 1 hour. For real-time monitoring, custom metrics, or alerting, consider Claude Code's OpenTelemetry integration, described at `https://code.claude.com/docs/en/monitoring-usage`.